The full verification list for a Claude Managed Agents workload authorization grant (a short-lived agent JWT, in beta and available by request) has ten checks: issuer, signature, `typ`, `aud`, time window, `resource`, `aud_tenant` if you use it, caller policy, scope and `jti` replay. Your OAuth authorization server runs all of them on the grant and its token request before it issues any access token.